Refunds at a concert venue's box office are issued by an agent, and the dashboard developer wants to show a staff name beside each one. Her workaround has been to ask the agent to type the name into the tool arguments. Her draft column header reads "Approved by".

Self-hosted Claude Managed Agents can carry that identity in the agent token of a tool call. With `agent_identity.actor.enabled` (environment variable `CMA_AGENT_IDENTITY__ACTOR__ENABLED`, default `true`), the server adds two claims. `actor_sub` is the subject of the caller that created the session. `actor_iss` is the `issuer_url` of the `auth.issuers` entry that the caller signed in through.

The header should read "Session started by", because neither claim means that the caller approved the call. Tokens omit both claims when the issuer's `subject_claim` names a claim other than `sub` or `oid` and `stable_subject` is `false`.